# Troubleshooting entry: HTTP proxies and Claude apps gateway login

**Applies to:** Claude Code `/login` on machines where `HTTPS_PROXY` or `HTTP_PROXY` is set and the organization signs in through a Claude apps gateway.

**Background.** Claude Code refuses a gateway whose hostname resolves to any public address, reporting `Gateway hosts must be on your organization's private network`. That host error is solved in DNS, for example by removing the public-range AAAA record that an AWS internal dual-stack load balancer returns or by using a separate internal-only name, or by declaring the block when it is public space your organization owns and uses internally. A proxy on the path to the gateway gets checks of its own.

**`Gateway login would go through proxy <proxy>, which is not on a private network`**
The proxy applies to the gateway host, and the proxy's own hostname resolves to a public address. Either add the gateway host to `NO_PROXY` so the connection is direct, copying the exact entry from the message, or switch to a proxy whose hostname resolves to private addresses. A proxy with only private addresses is permitted and doesn't cause this error.

**`<host> is on the declared network <block>, which Claude Code checks over a direct connection, not through an HTTP proxy`**
The gateway sits in a block listed in the `gatewayInternalNetworks` managed setting, and Claude Code verifies such a gateway directly. Put the `NO_PROXY` entry named in the message on the developer's machine.

**`Could not resolve the configured HTTP proxy`**
The proxy hostname doesn't resolve from this machine, typically because it isn't on the corporate network. Join the network or VPN and retry, or fix the proxy URL. `Could not resolve gateway host <host>` typically has the same cause and clears after connecting and retrying `/login`.